The positioning statement template in the competitive-brief skill of Anthropic's product-management plugin is used to extract each competitor's positioning. It reads: "For [target customer] who [need/problem], [Product] is a [category] that [key benefit]. Unlike [competitor/alternative], [Product] [key differentiator]." The first sentence captures the target customer, their need, the category and the key benefit; the second names the alternative and the differentiator.